**`org_data_export_started` and `org_data_export_completed`**

These two events in Claude Enterprise audit logs mark the beginning and the end of an organization data export. `org_data_export_started` is recorded when the export starts, and `org_data_export_completed` is recorded when it completes. Neither has an entity type, the label these logs use for the kind of object an event affects. Both were added on July 15, 2025. Audit logs are available for Enterprise organizations only.